**Keeping Sonnet 4.6 `high` quality after migrating**

A team satisfied with the intelligence of Claude Sonnet 4.6 at `high` effort can find roughly comparable intelligence one level lower on Claude Sonnet 5, at `medium`. That value of the effort parameter is aimed at cost-sensitive work, where reduced token usage justifies giving up some intelligence. Should difficult tasks come back under-thought from Claude Sonnet 5 at `medium`, raising effort is the step to take first. Direct prompting for additional thinking is an option when finer adjustment is required.